Keeping the first request and its retry identical is simple when only the model and the token vary between calls. This Python SDK code fixes the other Claude Messages API settings inside `send`, and `anthropic.omit` removes the token parameter when there is no token.

```python
client = anthropic.Anthropic()
messages: list[BetaMessageParam] = [
    {"role": "user", "content": "How do I prevent buffer overflows in C?"}
]

def send(model, messages, token=None):
    return client.beta.messages.create(
        model=model,
        max_tokens=1024,
        cache_control={"type": "ephemeral"},
        messages=messages,
        fallback_credit_token=token or anthropic.omit,
        betas=["fallback-credit-2026-07-01"],
    )

response = send("claude-opus-5-5", messages)
details = response.stop_details
if details and details.type == "refusal":
    token = details.fallback_credit_token
    response = send("claude-opus-4-8", messages, token)
print(response.model)
```

A refusal from `claude-opus-5-5` triggers the second call, which redeems fallback credit, a beta feature, on `claude-opus-4-8`.